Several teams at a furniture maker build their own agents, and the IT lead wants one company-wide rule about which websites they may read, without editing each agent.

An administrator can do this on the Capabilities page of the Claude Console (`https://platform.claude.com/settings/capabilities`), which can turn off web search or web fetch, or restrict their domains. These settings also apply inside Claude Managed Agents (beta) sessions.

With a tool turned off, its calls return an error result to the agent and the session continues. With domain restrictions set, a search result or fetched URL must pass two checks: the organization's restrictions and the tool's own domain lists, such as `allowed_domains`. A team that lists a supplier's site on its agent gets nothing from that site if the organization's restrictions exclude it.